**What Sourcegraph's Staff Said About Cody and Claude 3**

Two people from Sourcegraph spoke in Anthropic's case study on Cody, the company's AI coding assistant. Cody analyzes an entire codebase so that its chat and other tools reflect the full project and are not limited to isolated snippets.

**Beyang Liu, Chief Technology Officer and cofounder**

*On the product:* Liu said that Cody "accelerates the inner loop of software development" and named its features as "inline completions, codebase-aware chat, inline editing, and tools that alleviate some of the day-to-day burdens that developers experience."

*On the choice of model:* "We've decided to use Claude as our default chat model in Cody," he said. "It's fantastic at incorporating the context we provide into accurate answers about a user's private codebase and writing code that fits within the context of your code." In his view the Claude 3 family, from Opus to Haiku, supplied several great points along the frontier of speed and intelligence, and these powered multiple Cody features.

**Philipp Spiess, Software Engineer**

*On output quality:* Spiess said that Claude 3 models excelled at following instructions and produced production-ready code with no need for manual intervention or code snippets.

*On what was coming next:* "Our users will soon have the ability to reliably generate code changes, especially with the Claude 3 Haiku model," he said. "Before, no model offered the latency required to make code edits." Latency is the delay before a model responds. His first sentence was a prediction, and he added that Sourcegraph was at that point prototyping features for the use case.